**Q: Before designing five specialist agents for a "compare these vendors, then summarize" job on Claude Managed Agents, should I try something simpler first?**

Yes: one agent that delegates to itself. The smallest useful roster (the agents a coordinator can hand work to) has a single entry, `{"type": "self"}`. Pass this to `client.beta.agents.create` in the Python SDK:

```python
multiagent={"type": "multiagent_20261001",
            "subagents": {"type": "enabled", "predefined_agents": [{"type": "self"}]},
            "workflows": {"type": "enabled"}},
```

The coordinator can then assign each vendor to a copy of itself as a self-contained sub-task and merge the reports that come back. Workflows stay on, so the `system` prompt should also say when to start a workflow run. This beta feature suits work that splits into independent pieces. Extra solvers or checkers that redo the same answer are the wrong use, because each pass multiplies the cost of every answer.